**Under which permission policies does `ant beta:sessions connect` ask me to approve tool calls?**

*I thought only `always_ask` could pause a Managed Agents tool call, so with `auto` I expected never to be asked.*

Both policies can leave a call waiting for approval. It happens under `always_ask`, and it also happens under `auto` when no determination was made for the call. In either case, the terminal view of `ant beta:sessions connect <session-id>` replaces its input line with the question **Allow tool call?** and offers three answers:

- **Yes**
- **No**
- **No, and tell the agent why**

Your choice goes to the session as a `user.tool_confirmation` event, which the `ant` CLI sends for you.